During a quarterly review, an internal auditor asks how she can tell which transaction-aggregation rules an assistant set up, and why those rules have no end date.

The tres-rollup-rules skill in the TRES Finance plugin for Claude Code gives Claude three instructions for the entries it sends when creating rollup rules, which consolidate repetitive sub-transactions into daily or monthly entries.

First, Claude is told to always set `createdBy: "AI"`, so that the rule is attributed to AI in the audit trail. Second, it is told to omit `startDate` and `endDate` unless the user wants the rule bounded. Leaving them out makes the rule open-ended, which explains the missing dates. Third, the nested `rule` object should include only the optional filter fields that the user or the analysis actually set. An unused optional field, such as `methodIds` or `minAmount`, is left out and is not sent as `null`.